Three success flags answer three UI calls when a Claude Code mod runs under `claude plugin test`. A stub, meaning a stand-in for Claude Code passed to `on`, returns `{ value: { isPlaced: true } }` for `$.ui.open` and `{ value: { isCopied: true } }` for `$.ui.copy`. A sent notification is `{ value: { isSent: true, channel: 'terminal_bell' } }`, the answer for `$.ui.notify`. To verify what the notification said, read its title from `e.title` and its text from `e.text` in that stub.